Someone building chart scripts for a research boutique had already finished the two revenue breakdowns, by product and by geography, and wanted to know what else the financial pages needed. The Financials section (pages 21-24) of the initiating-coverage report template, from the equity-research plugin in Anthropic's `anthropics/financial-services` repository, lists six more charts and gives a form for each. Revenue growth trajectory is a line with annotations. Gross margin evolution is a line chart, while operating margin progression can be either a waterfall or a line. Free cash flow trajectory combines bars and a line. Key operating metrics go into a multi-panel dashboard. Last comes a scenario comparison, a grouped bar chart that sets the Bear, Base and Bull cases side by side. The developer wrote one script per chart from that list.